**Worked example: one team runs the Claude Tag habit checklist**

Priya's team has finished the Claude Academy course "Introduction to Claude Tag" and wants to see how its day-to-day work with Claude compares with the habits the course teaches. They use the team-habits checklist from the course's final lesson.

The team works with Claude in three channels. Most of the requests to Claude land in #support-requests, so Priya chooses it. The checklist covers one channel, and the ideal choice is the one where the team gives Claude the most work.

Priya does not fill it in alone. She brings in her two teammates, because the lesson's main point is that these habits are the team's and not one person's, so they should be checked together. The three of them go down the rows and answer "yes" to some and "no" to two. Each of the two "no" answers shows a single thing to try and names the lesson in the course that covers it, so the team knows where to reread.

When the final row has an answer, the checklist assembles a message addressed to Claude. Priya posts it in #support-requests, where it asks Claude to get the remaining habits started with the team. The team also writes the outcome of the review down somewhere Claude can read it.

That matches the result the lesson aims for: the checklist answered for one channel, and the message posted that gets the first gap started.